Suppose a shell command or HTTP hook in a Claude Desktop Code session needs to call `api.anthropic.com`, the organization's inference provider, or its OTLP collector. On a machine where the sandbox is running, the network sandbox is limited to an administrator-defined set of hosts, so the destination must appear in that set. Administrators define it with the `allowedEgressHosts` key.